**Q: My organization has Zero Data Retention turned on. I'm signed in to Claude Code with my claude.ai account, so ultrareview should work, right?**

It won't. A claude.ai login is required for ultrareview, Claude Code's deeper cloud review, but it isn't sufficient. Any one of three organization-level conditions blocks it:

- Zero Data Retention is enabled
- The HIPAA configuration is applied to Claude Code and Cowork
- The organization uses customer-managed encryption keys (CMEK)

Your organization falls under the first. To review your changes locally, run the command without `ultra`:

```text
/code-review
```

That review runs in your own session, checks the changes on your branch for correctness bugs, and reports them in your conversation. It works on any plan and counts toward usage or API billing like the rest of the session.